The `client.beta.messages.batches` path replaces `client.messages.batches` when a Message Batch in the Claude Ruby SDK needs beta features. Switching the path is half of the change. The call also receives a `betas:` argument, placed at the same level as `requests:`.

```ruby
batch = client.beta.messages.batches.create(
  requests: requests,
  betas: betas
)
```

In this example, `requests` holds the request hashes, each with `custom_id` and `params`, and `betas` holds the beta features the batch uses.